**I'm creating a self-hosted environment for Claude Managed Agents in Python. Where in the config do I set pool size, capacity and network rules?**

You don't set them there, because those sub-fields don't exist. `{"type": "self_hosted"}` is the whole config. Pooling, capacity and networking are things you manage on your side, since the container that executes tools runs on your infrastructure.

The full call through the Python SDK's beta environments API looks like this:

```python
import anthropic

client = anthropic.Anthropic()

environment = client.beta.environments.create(
    name="self-hosted", config={"type": "self_hosted"}
)
```

The new environment has an `env_...` ID, which your worker and your sessions both use as `environment_id`.